A furniture chain has 14 warehouses, each with its own stock-lookup server. A script loops over the addresses to build one agent for store staff, giving every entry the label `warehouse`. More warehouses are due to open, and the developer wants to check the design.

Two limits of the MCP connector in Claude Managed Agents (beta) apply. An agent may declare at most 20 Model Context Protocol (MCP) servers, so 14 fit and six more could be added. Names, however, must be unique within the `mcp_servers` array, so repeating `warehouse` breaks the rule. The script should produce distinct names such as `warehouse-leeds` and `warehouse-bristol`, each 1–255 characters long, and emit one `mcp_toolset` per server whose `mcp_server_name` matches. A 21st warehouse server would not fit in the same agent.